# Locked, turned off and left alone: customization in Claude Code's HIPAA settings example

`settings-hipaa.json`, the sample managed settings file in the anthropics/claude-code repository, treats Claude Code's extension points in three ways. Managed settings are those the organization deploys in `managed-settings.json`.

| Treatment | What it covers |
|---|---|
| Must come from managed settings | Hooks, MCP servers, permission rules, plugins, skills and agents |
| Turned off | Remote Control, artifact publishing, claude.ai skill and plugin sync, inbound messages from other sessions, `/auto-mode-setup` |
| Still loads or isn't locked | Bundled skills, built-in agents and hooks from plugins that managed settings force-enable still load; CLAUDE.md files and output styles aren't locked |

Nine keys produce the first row: `allowManagedHooksOnly`, `allowedHttpHookUrls`, `allowManagedMcpServersOnly`, `allowedMcpServers`, `deniedMcpServers`, `allowManagedPermissionRulesOnly`, `strictKnownMarketplaces`, `strictPluginOnlyCustomization` and `disableSideloadFlags`. The second row comes from `disableRemoteControl`, `enableArtifact`, `syncClaudeAiSkills`, `syncClaudeAiPlugins`, `crossSessionInbound` and `skillOverrides`. Although `/auto-mode-setup` is off, the `autoMode` key keeps the built-in auto mode rules in force.

MCP servers have both an allowlist and a denylist. The allowlist never evaluates the built-in browser, computer use and IDE servers, and `deniedMcpServers` names them. Denying `ide` has a cost in terminal sessions: Claude Code (local mode) can't connect to VS Code or a JetBrains IDE, which ends `/ide`, IDE diff views, selection context and diagnostics.

Bundled and personal customizations fare differently. Bundled skills and built-in agents load, while `strictPluginOnlyCustomization` keeps a developer's own skills, commands and agents from loading. `allowManagedHooksOnly` has a side effect too, since `/goal` can't run while it is set. The README asks administrators to tell developers about these losses before they deploy.